**Q: Twenty years quoting jobs here. What does the Claude for Manufacturing bid/no-bid score rest on? Standard cost, I'd guess, since that's what's easiest to pull.**

Not standard cost. The customer-inquiry-intake skill in Anthropic's Claude for Manufacturing plugin scores its bid/no-bid recommendation against capability, the plant constraint check, and actual cost on comparable closed work orders. It uses actual cost because that is the number that says whether the last job of this kind made money. Each comparable is cited as of the date its work order closed, along with how old it is. The skill notes that a comparable from two years ago was priced in a different material market, and the estimator should see that without going to look.